An estimator pulls up an offer from an anodizer and sees that the shop promised to hold its price only until a date that has now passed. He needs to know whether the number can still be used.

The supplier-bid contract in Anthropic's claude-for-manufacturing plugin keeps that date in `validity_until`, and two skills test it against different dates. The comparison in `supplier-quote-request` tests it against today. If `validity_until` is earlier, the bid is flagged expired; it is still shown, but it is not recommended until restated. A restatement arrives as a new bid whose `supersedes` field names the `bid_ref` it replaces.

The `quote-build` skill tests it against the quote's date. When `validity_until` falls before that date, the skill flags the price as expired on the internal sheet, where the estimator can see it.